**Can we sign off on voice mode with Inference hooks as the single safeguard?**

You shouldn't. In a Claude Enterprise organization, Inference hooks do send voice-mode prompts and tool calls to your endpoint, the AI security server that returns allow or deny verdicts. A small share of tool calls in voice mode isn't sent, however, which is why the hook shouldn't be your only control for voice.

Prepare your users for a different denial experience too. In voice mode, a deny from your endpoint usually ends the voice call with a general error message, and the deny reason that your server supplied isn't shown.